La Quinta, Baymont, Ramada and Wingate are presented as midscale brands, while Super 8, Days Inn, Microtel and Travelodge are presented as economy brands and Wyndham, Wyndham Grand, Dolce and Registry Collection Hotels as upscale ones. This three-level grouping of economy, midscale and upscale comes from the Claude marketplace listing for the Wyndham Hotels and Resorts plugin, which lets users explore these hotels within Claude.